**Allowed websites excludes Anthropic hosts**

The **Allowed websites** field of a Claude Tag connector, which names the hosts its credential may be sent to, can't include Anthropic's own domains. If the list contains an `anthropic.com`, `claude.ai`, or `claude.com` host, the connector can't be saved. `api.anthropic.com` is one example of an entry that blocks the save.